# The Slack and Teams message sweep in Claude Cowork

Work messages often arrive in several apps at once. The "Slack and Teams message sweep," a Claude Academy use case that takes about 10 minutes in Claude Cowork, gathers them into one list. Claude goes through unread Slack DMs and mentions, the Microsoft Teams activity feed and the Gmail inbox, arranges what it finds by topic, and drafts replies for the items that need an answer.

## Connectors

A connector is the link that lets Claude work directly with one of your tools. The sweep needs a connector for each tool Claude should use, and you control the permissions and access each one has. The Microsoft 365 connector covers the Microsoft side of the roundup: with it, Claude sweeps Teams chats and Outlook threads.

Claude reads Slack, Teams and Gmail live through these connectors. The list it returns therefore describes what is sitting unread at the moment of the run, and it does not depend on an export that may already be out of date.

## Where the drafts end up

The three apps differ in one respect that matters when you come to send replies:

| App | Can Claude save a draft there? |
|---|---|
| Slack | Yes |
| Gmail | Yes |
| Microsoft Teams | No |

Because Claude cannot save drafts in Teams, a reply written for a Teams message stays in the Cowork chat. Someone whose colleagues mostly write in Teams should expect to find those replies in the conversation with Claude, while Slack and Gmail replies can be saved as drafts in the apps themselves.